An ad in which a "925" hallmark, a brand wordmark, a model number or a care label must stay readable calls for extra care. The QuickDesign skill (quickdesign plugin, anthropics/claude-plugins-community) starts with the input: the text has to be legible in the source banana edit or first-frame reference. Next, the prompt names the exact text, and after rendering the first and last frames are inspected. These steps exist because, in the skill's words, the model has "no obligation to preserve it pixel-faithfully across motion", the model being Seedance 2.0 Reference-to-Video.